A wholesale florist lets an agent read growers' price sheets all week and place stem orders. The buyer expected to see every order first, yet several went through with nobody looking. The developer had put the ordering tool on `auto`.

In Claude Managed Agents (beta), `auto` is a permission policy built for long runs, where a person cannot approve every call. The server checks each call in the person's place and may allow it, deny it or pause it for approval. That makes it a server check and not a human checkpoint. There is a second limit: `auto` can read earlier tool results, so wording inside a grower's price sheet can influence how the server evaluates a later order.

Since the buyer must review orders before they run, the ordering tool's `permission_policy` should be `{"type": "always_ask"}`. Other tools in the long run can stay on `auto`.